The Claude API's Create Service Account Workspace Member endpoint (`POST /v1/organizations/workspaces/{workspace_id}/service_accounts`), which adds a service account to a workspace, requires an OAuth access token carrying the `org:admin` scope. Such a token comes from one of two places. The first is this command:

```bash
ant auth login --scope org:admin
```

The second is a workload identity federation (WIF) rule. Admin API keys are not accepted by this endpoint.